When a workload leaves Claude Fable 5 for another Claude model, its cached input may be billed at a different percentage of base input price. The starting point on Claude Fable 5 is 10%. Landing on Claude Opus 5.6, Opus 5.5, Sonnet 5.6 or Sonnet 5.5 cuts that to 5%, and landing on Claude Fable 5.2, Fable 5.1, Mythos 5.2 or Mythos 5.1 cuts it to 2.5%. This per-model percentage is the prompt caching read rate.